**Troubleshooting: limits that cost the answer on the Claude API**

*A request ends with no answer text after the output cap was lowered.* Check whether thinking is on. In that case `max_tokens` has to cover three things: the thinking, any tool calls and the visible text. If the thinking and tool calls use up a small cap, nothing remains for the reply. Raise the value above what healthy requests need.

*An agent loop finishes early, or delivers a smaller version of the job.* Look at the task budget, the token allowance shared across all requests in the loop that the model sees counting down. A budget set too tight can lead the model to stop early or scale the task down. If it was tightened to save time, note that a budget counts tokens, so it limits seconds only indirectly.

*Cache hits disappear partway through a task.* Two causes are worth checking. The first is code that adjusts the task budget while the task is running, since a mid-task change invalidates the prompt cache. The second is an elapsed-time clock, meaning text that shows the model how much time has passed against any limit. If the code updates that clock by rewriting earlier content, the cached prefix stops matching. Append the current time after the newest user message and leave everything before it untouched.

After any of these fixes, rerun the eval. Pressure to finish can cost quality, and a stop that fires costs an answer.